**I'm writing an integration test: send a user profile ID to Claude on Bedrock, assert success, conclude the ID is one of ours. Since Bedrock validates IDs, that's sound, right?**

That conclusion doesn't follow. Amazon Bedrock does act on user profile IDs, the values that identify your end customers: it rejects a malformed ID with a `400` on the requests that can carry one, and it can refuse requests for a profile with an open restriction or ban. A successful response, however, doesn't confirm that the ID matches one of your user profiles.

Claude Models on Google Cloud (Google managed) behaves the same way on these points, so the test fails to prove a match there too. Send only IDs of profiles you created, from linked accounts and projects.